**Q: I just want to use our internal plugins on claude.ai. The marketplace is on the company's GitHub Enterprise Server, and I haven't connected a GitHub Enterprise account to Claude. Is there a way to skip that?**

Yes. Ask an Owner of your Claude organization to add the marketplace in the claude.ai organization plugin settings. Anthropic's backend then fetches and syncs the repository using the GitHub App from the GitHub Enterprise Server (GHES) admin setup, and nothing is needed per user once it's added.

The Owner does need their own GitHub Enterprise account connected to Claude with read access to the marketplace repository, and the GitHub App must be installed on that repository. Adding the marketplace yourself from user settings would require your own connection. GHES support is available on Team and Enterprise plans.